**Annotated budget request for an iterative eval loop on a Claude app**

Below is a request for a spending ceiling before hill-climbing, which is the practice of changing a Claude-powered app round by round and re-scoring it on a fixed eval. The figures are illustrative.

> Plan: 5 rounds, 2 reps, 80 cases. One pass at one rep costs $7. Total: (5 + 1) × 2 × $7 = $84, plus a rough allowance for analysis. What total spend are you comfortable with?

**The formula.** It is `(N + 1) × R × $X`, with N rounds, R reps and $X for a single pass at a single rep. The extra 1 is the baseline run.

**Where $7 comes from.** Add up the `usage` fields over every case in a recent results file, or in a small sample run when no file exists. A model-graded eval includes its judge calls in that sum. Multiply by the per-token prices of the provider actually in use. On Bedrock, Vertex or another provider, ask for or look up those prices instead of borrowing first-party ones. Cached reads cost less than base input.

**The allowance.** Each round has analysis turns, which are typically small next to the eval itself.

**Time.** Any duration quoted alongside the request comes from timing a real end-to-end run and scaling it.

**The commitment.** Five rounds, two reps and 80 cases are what must run. If the reps or the data split later lift the total past the approved ceiling, say so before continuing, and do not quietly drop cases to fit.